**Q: I'm just getting started with Claude Managed Agents on Amazon Bedrock. What does the memory part of the API cover, and where do its endpoints live?**

The Memory Stores API in Claude Managed Agents for Amazon Bedrock, which is in beta, puts every endpoint under one base path: `/anthropic/v1/memory_stores`. It deals with three kinds of resource. Memory stores are the top level. Memories sit inside a store, under `/anthropic/v1/memory_stores/{memory_store_id}/memories`. Memory versions are the third kind, reached through `/anthropic/v1/memory_stores/{memory_store_id}/memory_versions`. Because memories and memory versions are nested beneath a store, their paths always include the store's `memory_store_id`.